**`delta.usage` is missing on the closing event**

*Direct HTTP integration, no SDK. On `message_delta` from the Claude Messages API I look for token usage under `delta`, next to the stop reason. Nothing there.*

You are one level too deep. The closing `message_delta` of a streamed tool call has this shape:

```sse
event: message_delta
data: {"type":"message_delta","delta":{"stop_reason":"tool_use","stop_sequence":null},"usage":{"output_tokens":89}}
```

`delta` holds `stop_reason` and `stop_sequence`. `usage` sits beside `delta` at the top level of the event, so the path to the count is `usage.output_tokens`, which is 89 here, while the path to the stop reason is `delta.stop_reason`. Use that second value as your gate for executing tools: run a tool call only when it equals `tool_use`. A stream has one or more `message_delta` events, followed by `message_stop`.